**Q: How do I mention a deprecated endpoint in an Agent Skill without it taking over the instructions?**

Split current from legacy. Describe what Claude should use today under a "Current method" heading, then place the retired approach in an "Old patterns" section, for instance inside a `<details>` block whose summary labels it as deprecated:

```markdown
## Current method

Use the v2 API endpoint: `api.example.com/v2/messages`

## Old patterns

<details>
<summary>Legacy v1 API (deprecated 2025-08)</summary>

The v1 API used: `api.example.com/v1/messages`

This endpoint is no longer supported.
</details>
```

Here `api.example.com` is a placeholder for your own service. The layout keeps historical context available in the Skill while leaving the main content uncluttered.